**Keeping a custom Microsoft Foundry address through a console sign-in**

To keep a Foundry address that a computer's Claude Code managed settings define beside `ANTHROPIC_FOUNDRY_API_KEY` or `ANTHROPIC_FOUNDRY_AUTH_TOKEN`, copy it into **Azure AI Foundry base URL** on the Enterprise Admin Console's **Connection** page. Custom request headers must be absent from both the page and the managed settings. Without that step, and with Microsoft Foundry as the console's provider, signing in overrides the local address and every Foundry request is refused. If the address isn't needed, set `ANTHROPIC_FOUNDRY_RESOURCE` to the console's resource and drop `ANTHROPIC_FOUNDRY_BASE_URL`.